Marek runs a small recipe-planning app whose assistant has six tools with short descriptions. After reading about agents that look up their tools on demand, he worries that his simpler design is wrong and starts planning a search layer.

He can skip that work for now. The technique he read about is progressive discovery, a Model Context Protocol (MCP) client pattern in which the host defers tool definitions and loads them into the model's context only as needed. It is best used when definitions take up large parts of the context window. For a small set of tools whose definitions fill only a small part of the window, loading all of them is fine. The signal to watch is the share of context: once definitions take up a significant part of the available context window, an MCP client should switch to progressive discovery.